**Q: When there's no existing file and Claude has to build a Word document from nothing, which library does the claude-agent-sdk-demos docx skill reach for?**

It uses docx-js, which creates Word documents with JavaScript or TypeScript. The skill's workflow for a new document begins with a mandatory complete read of its reference file `docx-js.md`. Claude then writes a JavaScript or TypeScript file that builds the content from the Document, Paragraph and TextRun components. The last step exports the result as a .docx file using `Packer.toBuffer()`. The skill says Claude can assume that all dependencies are installed. This route applies to creating a document from scratch; for editing an existing file, the skill switches to a Python library called the Document library.